`/author-commerce-evals`, a command in Anthropic's commerce-builder plugin for Claude Code, gives Claude four rules for authoring eval cases. Use real ids only. For each pinned behavior, write one case where that behavior would be wrong. Use an `expected` field wherever a field can decide the outcome, and write any rubric so that its PASS and FAIL wordings cannot both hold. For each case, ask what a lazy agent would do and pin against it.